**Q: I asked Claude for a long research write-up. Do I have to sit here with my laptop open until it finishes?**

Usually not. In the unified Claude experience, where chat and Claude Cowork share one conversation, more involved tasks keep running in the cloud after you close your laptop or leave the page. The result is waiting in the conversation when you come back. You could ask "Research the top project management tools for small teams and write up a comparison. I'll check back later," and then walk away.

The exception is a task that needs files or apps on your computer, which requires Claude Desktop to stay open. Unified Claude is available on Pro, Max, and Ultra plans, and on Team and Enterprise plans where **Chat and Cowork unified** is turned on.